**Prefill support by Claude model**

Prefill, meaning a developer-written `assistant` message placed last in `messages`, is accepted or rejected by the Claude Messages API according to the model. The API version plays no part. Claude 4.5 and earlier models accept a prefill, unless the model is retired on the platform you use, in which case all requests to it fail. Every other model returns a 400 error. For example, `claude-opus-4-5-20251101` takes a prefill where it is still served, whereas `claude-opus-5-6` rejects one.